**So if Zoom Scribe responds with an error status, a client of the Zoom plugin's Fast Mode Node proxy sees Zoom's own status code rather than a blanket 200, correct?**

Correct. The Fast Mode Node Example in the Zoom plugin's scribe skill passes Zoom's reply through to the caller. It reads the body with `response.text()`, sets its own status to `response.status`, labels the content as `application/json`, and sends the text on without parsing it:

```js
const text = await response.text();
res.status(response.status).type('application/json').send(text);
```

Here `response` is the result of the `fetch` call to Zoom Scribe's transcribe endpoint, and `res` is the Express response going back to the client. Whichever HTTP status Zoom returns is the one the client receives.